**What happened to each command of Claude's text editor tool**

Claude works on files through the text editor tool by issuing commands, which the developer's application carries out. Following those commands through the tool's releases shows how little the command set has moved since launch.

The initial release, `text_editor_20241022`, arrived on October 22, 2024 with Claude Sonnet 3.5, a model that has since been retired. It covered viewing, creating and editing files with five commands: `view`, `create`, `str_replace`, `insert` and `undo_edit`.

| Command | `text_editor_20241022` (October 22, 2024) | `text_editor_20250124` (March 13, 2025) | `text_editor_20250429` (April 29, 2025) | `text_editor_20250728` (July 28, 2025) |
| --- | --- | --- | --- | --- |
| `view` | Yes | Yes | Yes | Yes |
| `create` | Yes | Yes | Yes | Yes |
| `str_replace` | Yes | Yes | Yes | Yes |
| `insert` | Yes | Yes | Yes | Yes |
| `undo_edit` | Yes | Yes | Removed | Removed |

The columns run in release order, and these four versions make up the whole change log. The first two columns match because `text_editor_20250124` had exactly the capabilities of its predecessor. That version was optimized for Claude Sonnet 3.7, and its log entry of March 13, 2025 marked the introduction of standalone documentation for the tool.

Only one row changes. The release for Claude 4, `text_editor_20250429`, took out `undo_edit` on April 29, 2025 and maintained every other capability. An application written for either of the two 2025 versions from April onward therefore handles four commands, `view`, `create`, `str_replace` and `insert`, all of which date back to the original release.